Kwame inherited a logistics backend whose checked-in `CLAUDE.md`, the instruction file Claude Code reads every session, runs very long. He wants to cut it but can't tell which paragraphs earn their place.

The `/doctor` checkup in Claude Code proposes trims for a checked-in `CLAUDE.md`:

```text
/doctor
```

Its proposals cut content that Claude can derive from the codebase, such as directory layouts, dependency lists, and architecture overviews. It keeps pitfalls, rationale, and conventions that differ from tool defaults. In Kwame's file, the folder tree and the list of packages are the kind of material it proposes removing, while the explanation of why one service must never be called twice is the kind it keeps. Trimming matters because files over 200 lines consume more context and may reduce adherence.